A fact-checking tool for a newsroom follows whatever links a reporter's draft cites. Tomorrow's links are unknown today, so a fixed site list would not work.

This is the one case where `unrestricted` networking in Claude Managed Agents (beta) is appropriate: the agent must reach sites that cannot be listed in advance. The mode lets code in the cloud sandbox contact any host outside a general safety blocklist, and anything in the sandbox can leave it. These precautions go with it:

- Keep secrets and sensitive files out of the sandbox.
- Give the agent only the credentials that the task needs.
- Consider setting the `bash` tool's permission policy to `always_ask` or `auto`, because the default, `always_allow`, runs commands without approval.
- Consider watching the session's events.

A newsroom agent that checked only a known set of outlets would use `limited` networking with `allowed_hosts`.